A car-rental chain's Java assistant gets the name of its Claude model from an environment setting, and the latest name matches nothing in the editor's autocomplete list. The developer hunts for a builder on the model class, finds none, and considers passing the name as raw JSON.

`Model` is an enum-like class in the Anthropic Java SDK, and such classes have neither a builder nor `toBuilder()`. There are two ways to get a value. Where a constant exists, use it:

```java
import com.anthropic.models.messages.MessageCreateParams;
import com.anthropic.models.messages.Model;

MessageCreateParams params = MessageCreateParams.builder()
    .model(Model.CLAUDE_OPUS_5_6)
    .maxTokens(1024L)
    .addUserMessage("Explain the fuel return options")
    .build();
```

Where no constant exists, call the class's `of()` method for that value. The raw JSON idea fails: on a Messages request the SDK reads `model` before sending, so giving it a `JsonValue` makes `create()` and `createStreaming()` throw an `AnthropicInvalidDataException`.